**Q: Two of us are hill-climbing different parts of the same Claude app at once, one for cost and one for quality. I keep digging through folders to find the other report. Is there a shortcut?**

With the full viewer, yes. Each `/claude-api hillclimb` effort has its own flow directory, `.claude/hillclimb/<flow>/`, containing its own `report.html`. Point the `--index` flag at the parent directory:

```
build-report.mjs --index .claude/hillclimb/
```

Run through `node` or `bun`, this writes an `index.html` with a link to every child flow's report, which suits flows running in parallel like yours. The script is `shared/evals/report/build-report.mjs`, relative to the claude-api skill's base directory. Index generation is a full-viewer feature, so it needs that script on disk and not only `build-report-lite.mjs`.